The Claude API base URL is a required input when initializing an MCP tunnel on Claude Platform, where tunnels are in research preview. The `setup init` command, which registers the tunnel's certificate authority and retrieves its token, accepts the URL in either of two ways. A deployment that configures through the environment sets `API_URL`, and one that passes command-line arguments uses the `--api-url` flag.